**`iss` appears twice in Sign in with Claude, once in the callback URL and once inside the ID token. Two config values or one?**

One: `https://identity.anthropic.com/users`. That string names the issuer of the sign-in, and both places have to carry it.

On the callback, `iss` is a query parameter, so it arrives URL-encoded as `https%3A%2F%2Fidentity.anthropic.com%2Fusers`. Decode it and require an exact match. In the ID token, the JWT that your back end receives in exchange for the code, the `iss` claim must hold the same value.

Don't derive the issuer from the host that redirected the browser. The redirect comes from `auth.claude.com`, which isn't the issuer. Sign in with Claude is a Beta Service, so details can change.